**Surely deleting a Claude Managed Agents session force-stops it, even if archiving has to wait for the agent to finish?**

No, the two operations share the same restriction. A Claude Managed Agents (beta) session with the status `running`, meaning the agent is actively executing, can be neither deleted nor archived. You stop it yourself in three steps. Send a `user.interrupt` event by itself, with no other events alongside it. Wait for the status to change to `idle`, the state in which the agent is waiting for input. Then make the delete or archive call. An interrupt doesn't end a workflow run, so if one is still open, the final call might return a 400 error even though the session is `idle`.